Preserved thinking affects how Claude Haiku 5.5 treats thinking blocks that an application replays, meaning blocks from earlier responses that are sent back as part of the conversation. If the application edits earlier turns of that conversation, the replayed thinking blocks are invalidated. This behavior counts as a breaking change for code that was written for Claude Haiku 4.5, so any history-editing logic deserves review before migrating.